**Letter to a colleague who is wrapping the Anthropic Java SDK**

You asked what to keep in mind while you build our thin layer over the Claude API client. Four properties of the SDK affect your design.

First, leave a path for parameters that have no typed setter. The SDK is typed for the documented API, yet it also works with parts that are undocumented or not yet supported. Three methods cover the outgoing side: `putAdditionalHeader` sets a header, `putAdditionalQueryParam` sets a query parameter, and `putAdditionalBodyProperty` sets a property in the request body.

Second, do not throw away what comes back untyped. Undocumented response properties are read with `_additionalProperties()`. If your layer copies only the typed fields into our own objects, callers lose that access.

Third, understand why fields are represented as `JsonField<T>` and not as plain `T`. The type allows use of undocumented API functionality. It lets the SDK validate a response lazily against the expected shape. It also tells an absent value apart from one that is explicitly null, a difference your mapping should take care to preserve.

Fourth, expect no checked exceptions, the kind that the Java compiler forces a method to catch or declare. The SDK leaves them out for four reasons. They are verbose to handle. They encourage handling an error at a level of abstraction where nothing can be done about it. They are tedious to propagate, and they work poorly with lambdas, both because of the function coloring problem. Checked exceptions are widely considered a mistake in Java, which is why Kotlin omitted them. Decide deliberately which layer of our code handles errors, because the compiler will not prompt you.